**Questions and answers on the Backstory plugin for Claude**

*Where is Backstory listed?*
It appears among the plugins in the Claude marketplace, at claude.com/marketplace/plugins/backstory, under the tagline "Get answers on every deal."

*What does it connect Claude to?*
Backstory links Claude to a team's deal and account history. The listing spells this out as every email, meeting, call, and CRM record, where CRM means the team's customer relationship management system.

*Are its answers drawn only from the CRM?*
The listing says that they are not. It claims that answers rest on what actually happened, and not just on what got logged in the CRM. Records from the CRM are still among the material that Backstory connects.

*Which tools are named for records?*
Four of the plugin's tools have "record" or "records" in their names: `fetch_records`, `find_record_by_crm_id`, `preview_records`, and `top_records`. Of these, `find_record_by_crm_id` is the one whose name also mentions the CRM.

*Which tools are named for neither records, accounts, nor opportunities?*
Most Backstory tools carry one of those three nouns, but four do not. They are `backstory_home`, `get_engaged_people`, `get_scorecard`, and `situation_search`. The first of these, `backstory_home`, is the only listed tool that includes the plugin's own name.